An engineer building a code migration service notices that a long job stopped halfway through converting a repository. The job had a spending limit, and he fears the half-edited files are gone and the customer's migration must start over.

Nothing is lost. In Claude Managed Agents, a session (one stateful run of an agent) that reaches its session budget, the spend cap set at creation, is not terminated. It pauses and moves to the `idle` status with `stop_reason: budget_reached`. Both the conversation history and the sandbox where the agent's tools run are preserved.

To continue, he updates the session by either changing the budget's cap or removing the budget. That update resumes the paused work automatically, so he has no new session to create and no context to rebuild. His monitoring code should treat `budget_reached` as a pause awaiting a spending decision, distinct from the irreversible `terminated` status.